# Glossary: terms for steering a Messages API reply

**Prefill.** Text that the developer writes in an `assistant` message at the very end of `messages`. The same message placed earlier is not a prefill. It sets how the reply opens, such as in a fixed format or without a preamble. Claude 4.5 and earlier models that aren't retired on the platform in use accept it, and all other models return a 400 error.

**Top-level `system` field.** The home for instructions that apply from the first turn. The Ruby SDK calls it `system_`, and the C# and Go SDKs call it `System`.

**Mid-conversation system message.** An entry in `messages` with `"role": "system"`, used when an instruction should begin partway through. Only supported models take it. It follows a user turn immediately, remains there in subsequent requests, equals the top-level field in authority, and leaves the prompt cache for preceding content intact.

**Thinking.** Reasoning that Claude does before answering. `claude-opus-5-6` has it on by default. For a Claude 4.6 or later model where the default is off, send `thinking: {"type": "adaptive"}`.

**`thinking` block.** The item in a response's `content` that represents thinking. Its `thinking` field is an empty string if the request asked for no summary, yet the tokens are billed as output. One example reply of a single letter from `claude-opus-5-6` counted 31 output tokens.

**`text` block.** The item in `content` that holds the visible answer. Its index varies, because `claude-opus-5-6` might skip thinking on a simple question and return this block alone. Locate it by `type`.

**Effort.** A level that can be lowered so that a response uses fewer output tokens.